**`.claude/skills` and automatic skill discovery**

`.claude/skills` is the directory in which Claude Managed Agents looks for skills inside a GitHub repository. It has to be at the repository's root:

```
.claude/skills
```

Since August 7, 2026, a session that mounts the repository discovers any skills there automatically at session start. Those skills are then available to the agent for that session.